Claude Opus 5.5 reaches further than Claude Opus 5.6 in the compaction and preserved thinking beta, where thinking in kept turns can remain valid after the API summarizes older messages. Opus 5.5 appears on every platform that lists the feature. Opus 5.6 appears on the Claude API, Claude Models on Google Cloud (Google managed), Microsoft Foundry (hosted on Anthropic) and Claude Platform on AWS, but Amazon Bedrock and Microsoft Foundry (hosted on Azure) do not list it. Both are offered through the Messages API.